Slogans for a print-on-demand mug store go through a sorting step inherited from an older build: it walks every alternative in a reply, orders them by position and discards the ones that ended badly. Trying `claude-sonnet-5-6` with the OpenAI Python SDK, the developer notices that the loop only ever runs once.

That is expected. With the Claude API's OpenAI SDK compatibility layer (an official OpenAI SDK using `https://api.anthropic.com/v1/`), `choices[]` always has a length of 1. Its lone entry has fully supported `index` and `finish_reason` fields, so the loop collapses to a direct read:

```python
response = client.chat.completions.create(  # client: OpenAI client for the Claude API
    model="claude-sonnet-5-6",
    messages=[{"role": "user", "content": "Write a mug slogan for gardeners."}],
)
choice = response.choices[0]
print(choice.index, choice.finish_reason)
```

Raising `n` does not help: any value except 1 returns a 400 error, so more slogans mean more requests. The layer is mainly intended for model testing and comparison.